A translation bureau's glossary builder is about to switch to Claude Opus 5.6. The developer assumes that retention will work as it did for the previous model and is ready to change the model and deploy.

One thing needs checking first. Claude Opus 5.6 requires 30-day data retention unless the organization qualifies to use it with Zero Data Retention (ZDR). There are two possible ways to qualify. If the bureau is eligible for Enterprise Frontier Safeguards (EFS), the beta ZDR offering that writes encrypted safety data to the customer's own bucket, it can use EFS for Claude Opus 5.6. If the bureau has a Legacy ZDR arrangement, it might not need EFS and should check whether Claude Opus 5.6 is usable under Legacy ZDR.

Amazon Bedrock and Claude Models on Google Cloud (Google managed) differ: there, eligible customers can qualify for ZDR on this model without a bucket.